Every new hire on Priya's recruiting team receives a checklist: link these apps to Claude, add these instruction sets, then ask a colleague about the rest. Half the team ends up with a slightly different setup, and Priya wants one thing that people can install.

A Claude Cowork plugin is that one thing. Plugins are bundles that package three kinds of component together: skills (instruction sets that Claude loads dynamically for specialized tasks), connectors (links that let Claude retrieve data and take actions in apps and services) and subagents. They are available through the organization's private marketplace, so her recruiters get the bundle there instead of assembling the parts.

Administrators curate which plugins appear in that marketplace and can control availability per team. Priya should therefore check with her admin that the plugin is available to her group. Claude Cowork is available on paid Claude plans.